**My runner finished a session and then just exited. Is it broken?**

*New to Claude Code self-hosted environments. My runner handled a session fine, and afterward the process was gone. I assumed it would stay up forever like a web server. Did something crash?*

Probably not. A Claude Code self-hosted runner, the process that runs cloud sessions inside your network, exits normally in three cases: it finished its sessions and drained, it reached its retire time, or it was told to stop. What you saw matches the first case.

After a normal exit, restart the runner so the environment has capacity again. The exception is an on-demand runner, which you don't restart because its work order is single-use. Self-hosted environments are in public beta on Team and Enterprise plans.